# Questions and Answers: Caveats on Tier 1 Systems in Claude for Manufacturing

The registry in `known-systems.md`, which belongs to the `custom-connector` skill of the Claude for Manufacturing plugin, places several systems at Tier 1 of the skill's access ladder. Each comes with conditions.

**Can the Microsoft 365 connector write?** This supported Anthropic connector is read-only by default. An admin can opt in to write access, but no write path to Teams exists.

**What should an engineer expect from Oracle NetSuite?** Its vendor-native MCP (Model Context Protocol) server is read-write and supported. NetSuite is heavily customized per account, so custom fields are to be expected.

**Is the write scope of Limble CMMS known?** It is unconfirmed for the vendor's server at `https://mcp.limblecmms.com/mcp`.

**Who produces the Limble credentials, and where do they go?** A Limble Super User creates an API key under *Settings → Configuration → API Keys*, and the secret appears only once. The values are set as `LIMBLE_CLIENT_ID` and `LIMBLE_CLIENT_SECRET` in the connector's environment and travel as the `Limble-Client-ID` and `Limble-Client-Secret` headers. They never enter the conversation.

**How is Autodesk Fusion reached?** It is a supported first-party integration that works with the desktop app only.

**Does Onshape substitute for Fusion?** It does not today. The skills `design-space-explore` and `rfq-to-quote` are built on Fusion, and no skill uses Onshape's server at `https://fs-mcp.labs.onshape.app/mcp`, so Claude is told to say that connecting it enables nothing. A plant that adds this Onshape Labs app anyway opts in to Onshape Labs, finds FeatureScript MCP Server in the Onshape App Store and clicks Subscribe. Sign-in is automatic with nothing to generate, and whether the subscription costs anything is unconfirmed.